**My client topped up credits a moment ago and sent me a screenshot of a positive balance. The Claude API still answers `linked_organization_spend_limit_reached`. Bug?**

There are two ordinary explanations on the credit side. A purchase can take some time to apply, so a request sent soon afterward may still receive this 402, and you should try again later. Also, some credits can't pay for linked billing requests, which are the requests your OAuth app charges to a customer's organization under Claude Platform OAuth (beta). A balance above $0 USD is therefore no guarantee. Credit may not be the issue at all: the same code covers the customer's spend cap for your app and their organization's monthly spend limit, and the response doesn't say which applies.